`asyncio.create_task(worker.run())` starts the always-on Python worker for a self-hosted Claude Managed Agents sandbox, where tools run on your infrastructure. The async client authenticates with the environment key through `auth_token`, and the key and environment ID are read from environment variables.

```python
import asyncio
import os
from anthropic import AsyncAnthropic
from anthropic.lib.environments import EnvironmentWorker


async def main() -> None:
    environment_key = os.environ["ANTHROPIC_ENVIRONMENT_KEY"]
    environment_id = os.environ["ANTHROPIC_ENVIRONMENT_ID"]
    async with AsyncAnthropic(auth_token=environment_key) as client:
        worker = EnvironmentWorker(
            client,
            environment_id=environment_id,
            environment_key=environment_key,
            workdir="/workspace",
        )
        task = asyncio.create_task(worker.run())
        await task
```

To shut down, cancel the task rather than killing the process.